Folder paths, a user name and similar session details travel to the model provider whenever a Claude Desktop on 3P session on Amazon Bedrock requests a review of Claude's actions. These requests exist so that actions judged risky can be blocked. The feature behind them is the safety check of Auto mode, for which sessions turn to the provider.